**Q: We prefer passing dependencies explicitly in our Go code. As far as I know, the Anthropic Go SDK can only get its OpenTelemetry tracer provider from `otel.SetTracerProvider`. Is there really no way to hand one to the client?**

There is. The Anthropic Go SDK has a client option, `option.WithTracerProvider`, that takes the tracer provider (the OpenTelemetry object that creates spans) you want that client to use:

```go
provider := sdktrace.NewTracerProvider(sdktrace.WithSyncer(exporter))
defer provider.Shutdown(ctx)

client := anthropic.NewClient(option.WithTracerProvider(provider))
```

Here `exporter` is a span exporter you've already built, such as the one returned by `stdouttrace.New(stdouttrace.WithPrettyPrint())`, and `sdktrace` is the alias for `go.opentelemetry.io/otel/sdk/trace`. The option can sit alongside other client options in the same `anthropic.NewClient` call.